Something odd happens on a Windows desktop where a hobbyist is writing a rules assistant for board games. He signed in to Claude from his Linux terminal inside Windows, and commands there work. When he starts his program from the ordinary Windows side, it behaves as if he never signed in.

His setup began correctly. On Windows, the `ant` CLI, the command-line tool for the Claude API, can be installed inside Windows Subsystem for Linux (WSL) with the curl install command:

```bash
curl -fsSL https://platform.claude.com/install/ant.sh | sh
```

He then ran `ant auth login` in WSL, which stored his credentials locally. The condition he missed is that a developer who signs in with the CLI inside WSL should also run their code inside WSL, so that the code finds the sign-in. He should launch the rules assistant from the same WSL environment where he logged in.